Marisa runs a small immunology lab and has watched colleagues paste questions into Claude with mixed results. She wants a proper, organized introduction to working with AI as a scientist, something she can finish over a few evenings, and she wonders whether she will get a credential to list at the end.

Claude Academy offers AI Fluency for Scientists (beta), a structured course that teaches scientists how to approach their work in an AI-fluent way. It contains 40 lessons and takes about 3 hours in total, so Marisa can spread it across a week of short sessions. She should know before she starts that the course awards no completion badge. What she takes away is a way of working with AI and the things she builds during the exercises. The course is marked as beta.